**Troubleshooting: listing RBAC Groups in the Claude Code Managed Settings API**

This entry covers `GET /v1/organizations/claude_code/managed_settings/rbac_groups`, which returns the RBAC (role-based access control) Groups that have Claude Code managed settings, ranked from highest precedence down. The API is a beta for Claude Enterprise organizations only.

**The request returns `404`.** Two causes are specific to the beta. The first is a missing header, since each request has to carry `anthropic-beta: ce-claude-code-managed-settings-2026-10-06`. The second is an organization that has not been enabled for the beta. Check the header first. If it is present and spelled exactly, look at whether the organization is enabled.

**A later page returns `409`.** The precedence order of the groups changed after you fetched an earlier page. Discard the partial results and list again from the first page, with no `page` parameter.

**You are unsure which key to send.** The accepted credential is an Admin API key at the organization level with the scope `read:claude_code_managed_settings`. Confirm both the kind of key and the scope.

**A group that was deleted still shows up.** This is expected. Deleted groups remain in the list while they have settings, and their `rbac_group_status` object has the `type` value `deleted`.

**The default settings are missing.** This is also expected, because the endpoint omits the default settings from its results.

**No settings appear in any entry.** Entries are summaries. They carry the group's ID, its status and its timestamps, and they never include the managed settings themselves.